Revoking a Zoom user's SSO token calls for `user:delete:token`, and getting a user's token calls for `user:read:token`. Both scopes are listed without a suffix, with `:admin` and with `:master` in the granular OAuth scopes reference of the Zoom plugin for Claude in anthropics/knowledge-work-plugins. A narrower listing, just `user:read:zak` or `user:read:zak:admin` with no `:master` entry, belongs to the endpoint "Get the user's ZAK".